The Roam Research connector, which lets Claude read, search and query a user's Roam graphs, lists 20 tools in the Claude marketplace. Five of them have names starting with "get": `get_page`, `get_block`, `get_backlinks`, `get_comments` and `get_graph_guidelines`. The tool list also contains `list_graphs`, two search tools named `search` and `search_templates`, and two query tools named `roam_query` and `datalog_query`.